Getting a certificate authority (CA) created, a server certificate made for `mcp-proxy`, and the CA added to the tunnel can all be left to the stack in a Claude Enterprise MCP tunnel deployment. The work runs through the beta tunnel certificate API, and it leaves the CA key in the deployment. It also requires a credential whose holder, whoever that is, can add or revoke a CA on the tunnel. An Owner creates that credential, the setup token, and the stack's setup component uses it.